Before a Total Liabilities + Equity figure can be stated, the model needs a Total Equity row, and that row sits under five components. Four of them appear as ordinary values: Common stock, Additional paid-in capital, Retained earnings and Other equity. The fifth, Treasury stock, is written in parentheses as a negative. Claude follows this layout when building the balance sheet in Step 6 of Task 2 (Financial Modeling) of the initiating-coverage skill, which is in the equity-research plugin of Anthropic's anthropics/financial-services repository on GitHub.